**Why server tools may run twice after a refusal retry**

Server tools can execute a second time when a refused turn is restarted from the beginning on another model. A restart occurs in two situations: the retry's conversation contains none of the turn's complete blocks, or the turn never completed a block. The application should throw away the blocks from that turn and match `container` to what the turn's first request sent. This behavior is the start-again choice for `messages` in a resumption token retry, part of the Resumable Messages beta (`resumption-2026-10-08`) on the Claude API.